**Long replies from the Telegram plugin for Claude Code get chopped mid-paragraph. What controls the split?**

Two settings do. `textChunkLimit` is the threshold at which a reply gets split, and splitting is needed because Telegram rejects messages over 4096 characters. `chunkMode` picks the strategy: `length` cuts exactly at the limit, while `newline` prefers paragraph boundaries. If you want breaks to land between paragraphs rather than at an exact character count, choose `newline`:

```
/telegram:access set chunkMode newline
```

Both keys are changed through `/telegram:access set <key> <value>`, and in the plugin's `access.json` they look like this:

```jsonc
"textChunkLimit": 4096,
"chunkMode": "newline"
```